**Q: Prerequisites for Enterprise Frontier Safeguards on Claude Platform on AWS?**

You need three things in place before starting the setup of Enterprise Frontier Safeguards (EFS), which is a beta feature:

* **The Admin role in the Claude Console.** You get it from the **Claude Platform on AWS** service page in the AWS Console by selecting **Admin** and clicking **Sign in**.
* **Access to EFS for your organization.** Having access doesn't enable EFS on any workspace, so turning it on remains a later step.
* **IAM permissions for your IAM principal** on the AWS side.

These sit at three different levels: your console role, your organization, and your AWS identity. Check each one separately.